Novelists drafting crime thrillers in a writing app sometimes have a scene request declined partway through a streamed reply. The developer's workaround scans the text for apologetic phrases and retries, which misfires whenever a character apologizes in dialogue.

The app reaches Claude through Claude Models on Google Cloud (Anthropic managed), the Anthropic-run Claude API tied to a Google Cloud project, and that offering supports purpose-built features for this. Streaming refusals and classifier refusals are both available. Three features sit under classifier refusals, and each is in beta: client-side fallback, server-side fallback and fallback credit. These are what the developer should evaluate in place of phrase matching.

Enterprise Frontier Safeguards is offered in beta too, along with Enterprise Frontier Safeguards for customer traffic and the Safety Cases API. Which models support any of them is stated under Availability on the feature's page.